**Indicating support for tasks in MCP capabilities**

An empty object is all it takes for a Model Context Protocol client or server to say that it supports tasks, the pollable handles used for deferred results. There is nothing to put inside it, because SEP-2663 (created 2026-04-27) defined no settings for the Tasks extension. The `{}` goes under the extension's identifier, which is `io.modelcontextprotocol/tasks`:

```json
"io.modelcontextprotocol/tasks": {}
```

SEP-2663 is preserved as the accepted design, and the current MCP specification takes precedence over it.